Rafael has already created an agent, stored as `reviewer`, and an Anthropic-hosted `anthropic_cloud` environment, stored as `env`. Now he wants the agent to start its work with a GitHub project's files in place. In Claude Managed Agents the repository is attached when the session is created, through the `resources` list. With the Python SDK, an `anthropic.Anthropic()` client and a GitHub token in `GH_TOKEN`:

```python
session = client.beta.sessions.create(
    agent=reviewer.id,
    environment_id=env.id,
    title="Cookbook audit",
    resources=[
        {
            "type": "github_repository",
            "url": "https://github.com/anthropics/claude-cookbooks",
            "authorization_token": GH_TOKEN,
            "checkout": {"type": "branch", "name": "main"},
        }
    ],
    betas=["managed-agents-2026-04-01"],
)
```

The repository is cloned into the container at session start, by default to `/workspace/claude-cookbooks`, and the skills in its root `.claude/skills/` directory are discovered then. A self-hosted sandbox would not work for Rafael here, because those don't clone GitHub repositories.